**Do I have to request LaTeX to get typeset equations from Claude?**

*Our physics homework site already renders LaTeX. I assumed the Claude API returns formulas as ordinary text unless you ask for markup. Should I add an instruction to turn LaTeX on?*

You have the default reversed. Claude's latest models already use LaTeX, the markup notation for typesetting math, when they write mathematical expressions, equations and technical explanations. A site that renders LaTeX is getting the notation it wants without any extra instruction. The applications that need a prompt change are the ones that prefer plain text: they have to say so in the prompt, telling Claude to skip LaTeX and similar markup and to write math with standard text characters.